**Bundling a remote MCP server with a Claude plugin**

To ship a Claude plugin together with a remote MCP (Model Context Protocol) server, the author lists the server's address under an `mcpServers` key, giving the entry a name, a `type`, and a `url`:

```json
{"mcpServers": {"expenses": {"type": "http", "url": "https://mcp.example.com/mcp"}}}
```

Anyone who installs the plugin gets a copy of its files, so API keys and other secrets have to stay out of this configuration. The JSON is saved at the plugin root in a file named `.mcp.json`.